A sales coordinator on her company's Claude Team plan wants a seat for a new hire and a feature switched on for herself. She is drafting a message to Anthropic's support, but her own organization is the first place to ask.

On Claude Team and Enterprise plans, members who need help with access, seats or features that the organization manages, such as turning on a feature or adding a seat, should contact their organization first. To find the right person, she opens Settings > Account in Claude, which usually shows whom to ask. If the organization's Owners have named an internal help contact, that is the person. If they haven't, it is the Primary Owner. For other questions, she can still chat with Fin, Anthropic's AI support agent.